A developer on a library-catalog assistant wants some of a hosted server's tools on and others off. His draft Claude request has two tool groups pointing at the same catalog server, plus a second server that he defined but never pointed anything at.

Both choices break a rule of the MCP connector, the beta Messages API feature for remote Model Context Protocol (MCP) servers. The `name` of each server in `mcp_servers` must be referenced by exactly one MCP toolset in the `tools` array, through that toolset's `mcp_server_name`. Two references are too many, and zero is too few. He merges the catalog groups into one toolset and expresses the differences per tool in `configs`:

```json
{
  "type": "mcp_toolset",
  "mcp_server_name": "catalog",
  "configs": {"delete_record": {"enabled": false}}
}
```

The second server either gets its own toolset or is removed.